**Prompt caching pricing on the Claude API**

Prompt caching prices cache writes and cache reads relative to a model's base input token price. A write to the 5-minute cache costs 25 percent more than base input tokens. A write to the 1-hour cache costs 2x base input tokens. A read, also called a cache hit, costs a fraction of the base input price. The read multiplier is set per model, so no single figure applies to all Claude models.